**Entry probe: what is and is not cost-bounded**

The entry probe is the first cell tested in the staircase walk over a Claude model × effort grid. It is budget-bounded because it is the top tier's cheapest cell, the one at low effort. The steps that follow a failed entry probe lack such a bound. Until a cell passes the quality floor there is no incumbent, the recorded passing cell whose cost limits later probes, so the rightward walk along the top row is cost-unbounded by construction.